A mobile developer named Tomás keeps a second terminal tab open all day for one job. Whenever Claude Code on Amazon Bedrock reports a credential failure, he switches tabs, signs in to AWS again, switches back and repeats his request.

The `awsAuthRefresh` setting in the Claude Code settings file replaces that routine. It holds a command, and Claude Code runs that command only after detecting that the AWS credentials have expired. Detection happens in either of two ways: locally, from the timestamp on the credentials, or from a credential error that the API returns. Once the command has refreshed the credentials, Claude Code retries the request with them, so Tomás no longer resends anything by hand. The setting does not run on a schedule or at every launch. Running at session start is the behavior of a different setting, `awsCredentialExport`.